**Side by side: a platform-held and a customer-held bucket in Enterprise Frontier Safeguards**

Under Enterprise Frontier Safeguards (EFS), the bucket for a customer's traffic can stay with the platform or be held by the customer. The arrangements differ in the need they meet, the reach of a failure, and the care the platform has to take with its own text.

| | Platform holds the bucket | Customer holds the bucket |
|---|---|---|
| Need it meets | Keeping the platform's prompts from the customer | Keeping safety data in the customer's cloud account, or letting the customer revoke its key |
| Key or bucket failure | Affects every customer whose traffic uses that key or bucket | Usually affects only that customer |

The failure row favors the customer-held side, though "usually" is part of the claim: containment to one customer is the typical outcome and isn't promised.

That side carries a cost in exposure. A customer who holds the bucket and also sends requests might infer text that the platform adds to those requests. The system prompt, tool definitions, and tool results all fall within that text. The risk doesn't depend on a Safety Case, the readable record that the customer's team reviews, since inference might happen when none exists. The platform should therefore keep secrets out of everything it adds.

The two needs in the first row can collide. A customer may need safety data in its own cloud account while the platform wants its prompts kept from that same customer. The first need points to the customer's bucket and key, and the second is met by the platform holding the bucket itself.